Sofia's supplier-audit agent saves notes as it goes, and she recently configured the Claude API to drop old tool output once the context gets large. Now she worries the cleanup will also remove the agent's record of what it just wrote down.

The concern is valid. Reads and writes through the memory tool are tool calls, so tool-result clearing can remove them, and the agent could lose track of what it just saved. Setting `exclude_tools: ["memory"]` in the clearing config keeps them from being cleared. The memory tool docs explicitly recommend this when the two features are layered.

In Python, with betas and demonstration thresholds from a Claude Cookbook run that also used compaction:

```python
betas = ["context-management-2025-06-27", "compact-2026-01-12"]
context_management = {
    "edits": [
        {
            "type": "clear_tool_uses_20250919",
            "trigger": {"type": "input_tokens", "value": 200_000},
            "keep": {"type": "tool_uses", "value": 6},
            "clear_at_least": {"type": "input_tokens", "value": 30_000},
            "exclude_tools": ["memory"],
        },
    ],
}
```